A freelance writer has been hired to rewrite the dialogue for a single harbor town in someone else's RPG Maker MV game. She did not build the area. Before writing a line, she needs to know where players can leave the town, which events sit on it, and what takes place in which spot.

For one area at a time, the RPG Maker Helper plugin by oasis-b offers `/explain-map`. The plugin is listed in the Claude marketplace, and the command is:

```
/explain-map
```

It walks through one RPG Maker map and covers three things: the map's exits, its events, and what happens where. That scope suits her contract, which concerns only the harbor town. A different command in the same plugin, `/world-map`, deals with every map and the connections between them. RPG Maker Helper is read only and supports RPG Maker MV and MZ projects.